An operations lead at a logistics firm, Kofi, is comparing ways to connect an AI assistant to the company's document store. He wants to know how much such a connection actually covers, and which side does what.

For the PaperOffice plugin in the Claude marketplace, PaperOffice gives both answers itself. On scope, it says the plugin offers more than 300 tools, which it describes as "a complete documents operations layer". On roles, it puts the split in two sentences: "Claude provides the intelligence. PaperOffice provides the document infrastructure behind it."

In practice, Kofi's colleagues would ask Claude questions or give it tasks, and Claude would use PaperOffice's tools on documents that remain stored in PaperOffice. The tool count and the description are PaperOffice's own claims about its plugin.